# Code Review: Tag Names in a Claude Prompt

**Under review:** Python code that builds a prompt for Claude on Claude Platform. The prompt uses XML tags, which are labels in angle brackets placed around each part of the text.

```python
prompt = f"""<instructions>
Summarize the new text of our returns policy in two sentences
for the help center. The old text is there for background.
</instructions>

<text_1>
{old_policy}
</text_1>

<text_2>
{new_policy}
</text_2>"""
```

**What works.** All three parts have their own pair of tags, so Claude can see where each one starts and stops.

**Change requested.** The names `text_1` and `text_2` mark boundaries but say nothing about which policy is new. The Python variable names don't help, because the app replaces `{old_policy}` and `{new_policy}` with the policy text before the prompt goes out. Claude is left to guess, and it might open its reply with "I'm assuming Text 2 is the new policy." Here that assumption is correct, but the next guess might be wrong.

**Author's question: which names are we allowed to use?** No official list of tag names exists, so the choice is yours. Pick a name that states what the tag contains, so Claude knows what that part of the prompt is.

**Suggested version:**

```python
prompt = f"""<instructions>
Summarize the new text of our returns policy in two sentences
for the help center. The old text is there for background.
</instructions>

<old_policy>
{old_policy}
</old_policy>

<new_policy>
{new_policy}
</new_policy>"""
```

The revision satisfies both halves of the rule for structuring a Claude prompt: one tag for every part, and a name on each tag that describes what's inside.